An infrastructure consultant plans to compare two sandbox vendors for a client. He set up the agent and its work queue for the first vendor last week and wonders whether he must create them again for the second.

With the webhook demos in anthropics/claude-quickstarts, including the Daytona one, he does not. The one-time setup is run from `managed-agents/self-hosted-sandboxes/webhook-demo/`:

```sh
ant apply .
```

This `ant` CLI command reads the agent from `agents/webhook-demo.md` and the self-hosted environment from `environments/webhook-demo.yaml`. It shows the plan, creates both once he approves, and records their IDs in `claude-lock.json`. The five webhook-started providers share that one directory, so the command is run once, whichever of them is deployed.